**Q: The StockPilot workshop has "MCP" in its title, so I assume the agent reads its inventory data over MCP during the exercise?**

It doesn't. The StockPilot workshop, titled "Compose multi-agent systems with Skills and MCP", calls MCP the production data-access pattern, but the exercise itself uses CSV files uploaded to the Claude Managed Agents (CMA) sandbox. The workshop describes that choice as "same lesson, simpler plumbing." The hands-on work is decomposing an overgrown inventory agent with three things: Skills, code execution and one well-placed subagent, all running on Claude Managed Agents. After each change you run the evals and watch which tasks flip.